**Q: Our Claude Code dashboard says "GitHub app required. Install the GitHub app to view analytics." What's it complaining about?**

That message means the Claude GitHub App hasn't been installed yet. Contribution metrics, the public beta that lets Team and Enterprise organizations compare code shipped with and without Claude Code, depend on that app, so install it from github.com/apps/claude on your organization's GitHub account. GitHub Cloud is required. A different symptom is an authenticated app with no data showing. In that case, check two things: that the GitHub App is in fact installed, and that your team has started using Claude Code. Data can also take up to 24 hours to appear after setup.